A used-book marketplace answers seller questions with the Claude Messages API and runs a pricing assistant on Claude Managed Agents. Its developer pulls the organization's ceilings, searches the output for the assistant's numbers and finds none.

Nothing is broken. The Rate Limits API endpoint `/v1/organizations/rate_limits` returns organization-level limits for the Messages API and its supporting resources. Limits for other products, Claude Managed Agents among them, are not included.

Each entry that does come back is a rate limit group. Model groups hold the limits that several model versions share, and the other groups cover the Message Batches API and the web search tool. To list one kind only, pass the `group_type` query parameter, which restricts the list to a single group type. Its values are those found in each entry's `group.type`, such as `model_group` or `batch`. The endpoint requires Admin API credentials.